# Lab exercise: classify Claude API error bodies in plain Python

**Goal.** Write a function that takes the HTTP status and JSON body of a failed Claude API call, prints the details and reports whether a retry is allowed.

**Sample input.** A request without `max_tokens` returns status 400 and this body:

```python
body = {
    "type": "error",
    "error": {
        "type": "invalid_request_error",
        "message": "max_tokens: Field required",
    },
    "request_id": "req_011CSHoEeqs5C35K2UUqR7Fy",
}
```

**Solution.**

```python
def may_retry(status, body, spend_cap_hit=False):
    detail = body["error"]
    print(status, detail["type"], detail["message"], body["request_id"])
    if status == 429:
        return not spend_cap_hit
    return status in (500, 529)
```

The specific type and message come from the nested `error` object, while `request_id` is read from the top level. The `spend_cap_hit` argument belongs to this exercise and is supplied by the caller; it is not an API field.

**Expected results.**

1. The sample returns `False`. So does every other 400 `invalid_request_error`: a missing `model` or `messages`, an empty `messages` array, malformed JSON, or a string where an integer is expected. A valid request has a valid model ID, a positive integer for `max_tokens` and a non-empty `messages` array.
2. 500 `api_error` and 529 `overloaded_error` return `True`.
3. 429 `rate_limit_error` returns `True`, unless a monthly spend cap caused it.
4. The access failures return `False`: 401 `authentication_error` (invalid or missing API key), 403 `permission_error` (the credential is not allowed to do this) and 404 `not_found_error` (unknown endpoint, or a model that is not found or not available to the organization).